**Reading a tool call and its toolset family from a response**

Code that handles a tool call from the Claude Messages API reads which tool was called from `name`, what it was given from the `input` map, and the call's identifier from `id`. A `caller` field is present too, with `{"type":"direct"}` as its default. If the tool is a toolset member, the family it belongs to is reported in an optional string that follows `^[a-zA-Z0-9_-]+$` and runs from 1 to 64 characters. That string is `toolset_name`, and all of these fields belong to the content block of type `tool_use`.